A person outside a company's Claude organization may still be able to connect their work account to Claude. If they belong to the company's Microsoft tenant, meaning its organization in Microsoft Entra, and they have the connector in Claude, their Claude plan doesn't matter. The reason is that a Global Administrator's approval of the Microsoft 365 connector is tenant-wide. Deciding who gets access takes a separate step: limiting who can connect.